To change permission mode in Claude Code, for example to enter or leave auto mode, a user has one control in each interface. Auto mode is the mode where a classifier reviews tool calls in place of approval prompts. According to Anthropic's instructions of August 7, 2026, someone working in the desktop app picks from the mode dropdown, and someone working in the CLI (command-line interface) presses Shift+Tab.